**Q: Multi-Agent Research System demo, just cloned it. How do I start it?**

Three commands get the `research-agent` demo from `anthropics/claude-agent-sdk-demos` running. The first installs the dependencies with `uv`, the second sets your Anthropic API key as an environment variable, and the third launches the Python agent:

```bash
# Install dependencies
uv sync

# Set your API key
export ANTHROPIC_API_KEY="your-api-key"

# Run the agent
uv run python research_agent/agent.py
```

Replace `your-api-key` with your real key. Once the agent is running, type a request in ordinary language, such as "Research quantum computing developments in 2025". The demo's subagents then research the topic, and the final PDF report lands in `files/reports/`.